`cypress-author` is a skill in the Cypress plugin for Claude, which is listed in the claude.com marketplace. It creates, updates and fixes Cypress tests of two kinds: E2E (end-to-end) tests and component tests. Its description says to use it when the user asks to create tests, add tests, write tests or update tests, to test a file or component, or to make a new spec.